**Logging which model handed off to which**

*We send `claude-fable-5-2` requests with the beta `fallbacks` parameter. I'd love a log line such as "model A declined, model B took over". Where would the names come from?*

They come from `response.content`. With server-side refusal fallbacks on the Claude API, each model that ran and declined during the turn leaves one block of `type: "fallback"`, which marks a switch point. `block.from.model` names the model that declined, and `block.to.model` names the one that continued. In TypeScript:

```typescript
for (const block of response.content) {
  if (block.type === "fallback") {
    console.log(`${block.from.model} declined; ${block.to.model} continued`);
  }
}
```

One limit: sticky turns carry no `fallback` block, so this loop prints nothing for them. To cover those, look for a `fallback_message` entry in `response.usage.iterations`.